Risk detection in self-hosted Claude Managed Agents lets you choose which agents Claude reviews for risky behavior. The best practice is to turn it on for all agents. With that choice, agents that you create later are reviewed automatically, so coverage includes new agents as well as the ones that existed at setup.